**Q: I assumed `verify_charts()` in Anthropic's initiating-coverage skill measures every chart file and fails the run if one is too small. Have I got that right?**

A: Neither part holds. In Task 4 of this equity-research skill, from the financial-services repository, the size check samples only the first 5 chart files. A chart at 300 DPI (dots per inch) should be larger than 50 KB, so any sampled file under 50 KB is flagged:

```python
for chart in chart_files[:5]:  # Sample first 5
    size = os.path.getsize(chart) / 1024
    if size < 50:
        small_files.append(chart)
```

Flagged files trigger a printed warning that they "may be low resolution". That warning has no effect on the final pass/fail verdict, which depends only on the four mandatory charts being present and a total count of 25 to 35.